**Q: My cost spreadsheet assumes Claude cache reads are always 10% of the input price. Does that still hold?**

Not for every model, since the price of a prompt cache read depends on which Claude model you call. There are three rates, each a share of the model's base input price:

- **2.5%:** Claude Fable 5.2, Claude Mythos 5.2, Claude Fable 5.1, and Claude Mythos 5.1.
- **5%:** Claude Opus 5.6, Claude Opus 5.5, Claude Sonnet 5.6, and Claude Sonnet 5.5.
- **10%:** other models.

On Claude Opus 5.6, for instance, 5% of the $4 base input price gives $0.20 per million tokens read. Give your spreadsheet a per-model rate instead of one constant.